A department head at a university library hears that "several people" want a certain integration enabled for Claude. Before deciding, he would like to know who those people are so that he can ask what they need it for.

List Connector Request Requesters, in the beta Claude API, gives him the members behind the ask:

```
GET /v1/organizations/connector_requests/{directory_connector_id}/requesters
```

The endpoint lists the members who asked for one directory connector, which is the connector identified by `directory_connector_id` in the path. The list has one entry per request, so its length counts requests. It is ordered newest first, which means the latest request appears at the top and the earliest at the end. The department head calls it with the ID of the connector in question and starts by contacting whoever asked most recently.